"Which argument does the token go in?" keeps appearing in the engineering chat of a textbook publisher, whose teams call Claude on Amazon Bedrock from four languages. Each team has a Bedrock bearer token, a string used instead of AWS credentials, and snippets copied from one team don't carry over to another.

The option has a different name in each Anthropic SDK, so the platform lead pins this table:

| SDK | Token goes in | Set on |
|---|---|---|
| Python | `api_key` | `AnthropicBedrock` |
| TypeScript | `apiKey` | `AnthropicBedrock` |
| C# | `BearerToken` | `AnthropicBedrockApiTokenCredentials` |
| Go | `BearerAuthTokenProvider` | `aws.Config` |

Python and TypeScript set the token on the client itself. C# sets it on a credentials object, and Go sets a provider on the AWS config. Anthropic's examples for all four languages put a region such as `us-west-2` beside the token: `aws_region` in Python, `awsRegion` in TypeScript, and `Region` in C# and Go.